**Q: I assume I have to upload our evaluation reports and program documents before Claude can map our theory of change. Which files does it need?**

None. Claude draws a theory of change, the cause-and-effect chain from your program's inputs to its impact, without any uploaded files. Type a sentence or two in chat covering three things: who the program serves, what it does, and what outcome it aims for. Claude fills in the causal logic between those points. For instance, saying that you pair high schoolers with adult mentors for weekly meetings over a year, aiming for higher graduation rates, is enough. Adding "where are the weak links" tells Claude to concentrate on the arrows and the assumptions behind them.